**`EnterWorktree` and its `path` parameter in Claude Code**

The `EnterWorktree` tool gained a `path` parameter in Claude Code 2.1.105 (April 13, 2026). With `path`, the tool could switch into a git worktree of the current repository that already existed. The release also improved cleanup of stale agent worktrees: those whose pull request (PR) had been squash-merged were removed rather than kept indefinitely.